**Calling Retrieve a Credential with curl (Claude API, beta)**

Retrieve a Credential returns one credential stored in a vault. A curl call to the Claude API at `api.anthropic.com` places the vault ID and credential ID in the URL, sets the version and beta headers, and passes the API key as a bearer token in the `Authorization` header:

```bash
curl https://api.anthropic.com/v1/vaults/$VAULT_ID/credentials/$CREDENTIAL_ID \
    -H 'anthropic-version: 2026-10-21' \
    -H 'anthropic-beta: managed-agents-2026-04-01' \
    -H "Authorization: Bearer $ANTHROPIC_API_KEY"
```